**Q: Once Anthropic's payments block is in my system prompt, Claude can't move money, so I can drop the approval step?**

Keep the approval step. The "Payments, account numbers, and financial records" block is prompt text that steers Claude, and it has no power to enforce anything. Whenever your agent has a tool able to move money, put a person's approval in front of every call to it. Run the block against your own tasks as well before relying on it. Its instructions reach beyond payments into reports, checks and messages, and adding it may alter the way Claude goes about routine work.